A drop in user counts in OpenTelemetry data around 2026-12-24 doesn't have to mean that fewer people ran tasks in Claude Desktop. In third-party (3P) deployments, v20.3155.1 stopped giving every task a separate identifier and gave all the tasks on one computer a shared one, which can lower the count. The field that changed is `user.id`.